**Anomaly handling in the payroll-prep skill**

An anomaly, in the payroll-prep skill of Anthropic's small-business plugin, is anything in a pay period that looks wrong, such as a missed punch or a rate change. A flag is the notice Claude raises about it. The skill governs how flags are raised, displayed and resolved.

Raising a flag replaces guessing. Punches, rates and classifications are never to be assumed, and hours that cannot be determined are named along with the person and the date. Silent correction is excluded as well, including for anomalies that seem obvious, on the reasoning that the owner may hold information Claude lacks. A punch gets written through `record_time` only when the owner stated the time and has seen the entry.

Display and review follow the person. Each flag is attached to the employee it affects and is not buried in a summary. Review proceeds as "One decision per person per issue," never as a batch. Claude is also told to keep the comparison with the prior period, because the skill regards a large unexplained move as the most useful warning available.

Detail lives in five reference files. `reference/anomaly_rules.md` holds every check, its threshold and its wording, while `reference/gotchas.md` lists the mistakes that shortchange a person or double-pay a period. The Gusto pull, spreadsheet upload, and roster and period setup are in `reference/timesheet_intake.md`. The run sheet's layout and totals block are in `reference/run_sheet_format.md`, and `reference/books_sync.md` covers journal entry structure and job-cost allocation.